A cloud administrator's organization has its Microsoft tenant in GCC High rather than the commercial cloud. Colleagues use Claude Desktop on third-party inference and want Claude to read their Outlook mail and SharePoint files. She isn't sure that the usual setup applies to her tenant.

The two Microsoft 365 connectors treat US Government clouds differently. The local connector, which is built into the desktop app, has built-in support for them. For GCC High and DoD, the administrator sets `azureCloud` in the connector's configuration. The remote connector, which Anthropic hosts, needs a separate connector deployment for US Government clouds, and that is arranged by contacting an Anthropic representative.

She can either configure the local connector with `azureCloud` set, or ask her Anthropic representative about the separate remote deployment.